A 3D printing shop has an agent that slices model files and remembers each printer's quirks between jobs. The owner wants the agent's commands to run on the shop's own machines and is planning disk space on the assumption that everything, the remembered notes included, will live there permanently.

Claude Managed Agents offers self-hosted sandboxes for this. With one, tool execution and the sandbox filesystem stay on infrastructure that the customer controls, so the slicing commands and working files are on the shop's hardware.

The notes are the exception. The contents of memory stores attached to a session remain stored by Anthropic and are copied to the sandbox for the session. The shop's disk therefore holds a session copy of the printer notes, while Anthropic holds the stored version. The geography for model requests is governed separately, by `inference_geo` in the agent's model configuration or the workspace default.